**Getting a first developer signed in to Claude apps gateway**

From the developer's seat, connecting Claude Code (v2.1.195 or later) to an organization's self-hosted Claude apps gateway takes three actions: type `/login`, press Enter at the **Cloud gateway** screen, and finish signing in through the browser. The terminal's login picker has no gateway option, so settings must name the gateway first. On a managed machine, an administrator adds three keys to the managed settings file, copying the gateway's `public_url` into `forceLoginGatewayUrl`:

```json
{
  "forceLoginMethod": "gateway",
  "forceLoginGatewayUrl": "https://claude-gateway.internal.example.com",
  "parentSettingsBehavior": "merge"
}
```